Website visibility in AI answers, as well as in search engines, is something a plugin in the Claude marketplace says it can improve. The plugin belongs to Ploy, an AI marketing platform. According to Ploy's listing, a user working in Claude can raise a site's visibility on both fronts, alongside other tasks such as building on-brand pages and creating landing pages for campaigns.